**Decision guide: does Google Tag Manager - Automations.app match the problem?**

The Claude marketplace on claude.com lists a plugin named Google Tag Manager - Automations.app. The questions below compare common situations with what its listing says it covers.

*Is the goal a review of a whole container?* Auditing Google Tag Manager containers, the units that hold a site's tags and triggers, is the first job that the listing names.

*Is something firing wrongly or not at all?* Tags (the code that Google Tag Manager deploys) and triggers (the rules for when that code fires) both appear among the things that the plugin troubleshoots.

*Does the trouble lie in analytics data?* According to the listing, troubleshooting extends to GA4 events, meaning events in Google Analytics 4, and to ecommerce measurement.

*Is consent involved?* Consent is named as a troubleshooting area in its own right.

*Does the question come from how the site or the tagging is built?* Two more areas apply here: single-page apps, which change their content without loading a new page, and server-side tagging, where tags are processed on a server.

*Would promotional text in the output matter?* The listing warns that the plugin's results may close with optional vendor promotion for services from Automations.app. Someone who plans to pass an audit or a troubleshooting result on to a colleague can check its ending for that promotion first.

A problem in any of the seven troubleshooting areas, or a need for a container audit, falls within the scope that the listing states for Google Tag Manager - Automations.app.